Claude Cowork is an Anthropic product, offered on paid Claude plans, that brings Claude Code's agentic capabilities to knowledge work beyond coding. It is built on the same agentic architecture that powers Claude Code, and it needs no terminal. Rather than responding to one prompt after another, Claude in Cowork takes on a complex, multi-step task and executes it on the user's behalf. The user describes an outcome, steps away, and comes back to finished work such as formatted documents, organized files or synthesized research.